**Q: We're on a Team plan and want skills that come from our own MCP servers to work in Claude Code. Where's the switch?**

It is `disableDirectMcpSkills`, which controls skills from MCP servers other than claude.ai connectors. The name is negative, so `false` is the value that turns the skills on for Team and Enterprise plans or on a cloud provider:

```json
{
  "disableDirectMcpSkills": false
}
```

Set it to `true` to turn those skills off. The key is managed-only: Claude Code reads it from your organization's managed settings, and it has no effect in user or project settings files. Versions matter too. Skills from MCP servers require Claude Code v2.1.331 or later, or v2.1.347 or later on a cloud provider.